Owen, a sales VP, dreads one moment in every board meeting: a question about a number he skimmed past. The colleagues he rehearses with haven't read the underlying data, so their practice questions are gentle.

Claude Cowork can stress-test the narrative, because after building the deck it has read every source behind it and knows where the weak points are. Owen follows up with:

```
You've seen all the raw data. Play devil's advocate — what are the three toughest questions the board could ask about this quarter, and where is our narrative weakest? Then update the speaker notes with how to handle each one, citing specific data points from the appendix.
```

The request covers both the hard questions and a way to handle each, placed in the speaker notes and tied to figures in the data appendix.